**Q: Patent office examination manuals: which ones can Claude reach through DeepIP?**

The DeepIP listing in the Claude marketplace names three under IP-office examination guidelines and manuals: the MPEP, the EPO Guidelines and UKIPO material. The MPEP is the Manual of Patent Examining Procedure used in the United States, the EPO is the European Patent Office, and UKIPO is the UK Intellectual Property Office. Claude gets search and retrieval over this material through the DeepIP connector, as one of several patent and IP-legal sources. The others include patents, prosecution file histories, USPTO PTAB decisions, telecom standards and German federal case law. Access is read-only, as it is for every tool on the connector.